**How Claude determines when to use a skill**

Whether a skill gets used is determined from just two fields, according to the skill-creator guide in Anthropic's financial-services repository. Since Claude reads no other fields for that purpose, the guide stresses that an author has to be clear and comprehensive in them about two matters: what the skill is, and when it should be used. The two fields are `name` and `description`, both found in the YAML frontmatter of SKILL.md.